A version string such as `2026-10-21` can accompany a request that lists a Workspace's members through the Claude API, and it travels as an HTTP header rather than in the URL. In curl the line is:

```bash
-H 'anthropic-version: 2026-10-21'
```

The List Workspace Members endpoint (`GET /v1/organizations/workspaces/{workspace_id}/members`) treats this as an optional string header, named `anthropic-version`.